**Jira and Confluence aside, what's in the Atlassian connector's tool list for Teamwork Graph, search and Loom?**

Teamwork Graph is the Atlassian foundation that the connector's listing calls open and interoperable and says the Rovo MCP Server leverages. The Atlassian connector for Claude lists three tools for it: `getTeamworkGraphContext`, `getTeamworkGraphObject` and `addTeamworkGraphContext`. Separately, the list includes a tool named simply `search`, and for Loom it includes `getLoomVideo`. The marketplace listing counts Loom, Rovo Search and Teamwork Graph tools, along with Jira and Confluence tools, among the core set that Claude sees directly when the server is connected.